`grade` keys are the fallback source of metrics for the built-in adapter in Claude Platform's hillclimb eval reporting. If the on-disk `_state.json` file omits `metrics`, `adapter.load()` takes the union of the `grade` keys and infers the metrics from it. Declaring `metrics` in `_state.json` is therefore optional with this adapter, even though `metrics` remains a required array in the `state.json` that the adapter produces for the renderer.